A backend developer, Luca, wants to save a pointer to each conversation next to the customer record in his own database. His current trick is to look for the newest transcript file on disk after every run.

The Python Claude Agent SDK delivers the identifier in the message stream. While iterating over `query()`, Luca watches for a `ResultMessage` and reads its `session_id`. The final text is in `msg.result`, which may be empty, so he guards it with `or ""`.

```python
from claude_agent_sdk import ResultMessage, query

async def run(prompt, opts):  # opts is a ClaudeAgentOptions
    session_id = None
    async for msg in query(prompt=prompt, options=opts):
        if isinstance(msg, ResultMessage):
            session_id = msg.session_id
            print((msg.result or "")[:80])
    if session_id is None:
        raise RuntimeError("No ResultMessage received; check API key and SDK version.")
    return session_id
```

If no `ResultMessage` arrives, the API key and the SDK version are the things to check.